`param.Opt[T]` is the type of most optional primitive request fields in the Anthropic Go SDK for the Claude API. Fields of this type are tagged `omitzero`, so an untouched one is not serialized. You fill one through a constructor such as `anthropic.String(string)` or `anthropic.Int(int64)`. A zero value is sent only when your code sets it, as `anthropic.Int(0)` does. With illustrative types:

```go
p := anthropic.ExampleParams{
	ID:   "id_xxx",                // required property
	Name: anthropic.String("..."), // optional property
}
```